# Incident review: report jobs that ended early on Claude Fable 5.2

**What happened.** A nightly Ruby job sent report requests to Claude Fable 5.2 (`claude-fable-5-2`) through the Anthropic Ruby SDK. A few reports came back unfinished, and the job recorded them as complete.

**Cause.** Those requests had been refused. Refusal fallbacks, which let another model take over a refused request, are opt-in on the Claude API, and without them a refused request simply stops. The job had configured none. It did contain a refusal check, but the check compared `stop_reason` with the string `"refusal"`, while the SDK returns the Symbol `:refusal`.

**Repair.** The job's provider supports server-side fallbacks, so the call now sends the `fallbacks` parameter with the beta header `server-side-fallback-2026-07-01`. This is the recommended default for new `claude-fable-5-2` code. The call moved from `client.messages` to `client.beta.messages`, because `betas:`, an array of beta name strings, is valid only on `client.beta` methods.

```ruby
message = client.beta.messages.create(
  model: :"claude-fable-5-2",
  max_tokens: 16000,
  fallbacks: [{ model: "claude-opus-4-8" }],
  messages: [{ role: "user", content: report_request }],
  betas: ["server-side-fallback-2026-07-01"]
)

if message.stop_reason == :refusal && message.stop_details
  puts "Refused: #{message.stop_details.explanation}"
end
```

The corrected check tests for the Symbol and then for the presence of `stop_details`, the structured description of the refusal, before reading a field from it.

**Limit of the repair.** The `fallbacks` parameter fits only providers with server-side support. Should the job move to a provider without it, the parameter has to be removed, and the SDK retries instead through `Anthropic::BetaRefusalFallbackMiddleware`, which is installed on the client.